**Q: So the study plan from Anthropic's Law Student plugin is basically a one-time calendar I print out and tape to the wall, right?**

Not as designed. The `study-plan` skill in the anthropics/claude-for-legal repository calls its output "a living plan, not a calendar export." It lays out weeks to the exam, sessions per day, subjects per week and session types, and then it adapts as you actually do the sessions. The plan has a second job too: it gives the plugin's downstream skills (bar-prep, flashcards, drill and irac) a shared schedule to honor. Because of that shared schedule, you aren't asked "what do you want to study today" every time you open a session.